An online jewelry seller has three finished clips and needs one file to upload. She is afraid that joining them will blur the fine detail.

The QuickDesign skill's UGC video pipeline (quickdesign plugin, anthropics/claude-plugins-community) joins segments with one command:

```bash
quickdesign video concat <seg1.mp4> <seg2.mp4> <segN.mp4> -o <final.mp4>
```

The raw ffmpeg fallback first writes a list file and then reads it:

```bash
printf "file '<seg1.mp4>'\nfile '<seg2.mp4>'\n…\n" > /tmp/concat.txt
ffmpeg -y -f concat -safe 0 -i /tmp/concat.txt -c copy <final.mp4>
```

Every segment shares the same parameters: 1080×1920, 24fps, H.264 video and AAC audio. The concat is therefore mux-only, meaning the streams are copied without re-encoding, and the pipeline states that there is zero quality loss.

There is one exception. If a segment was forced to a different resolution, such as a 720p fallback caused by a credit shortage, the `concat` filter with re-encode is used instead.